A fresh build environment for a Rust service that talks to the Claude API has two prerequisites: a Rust toolchain at version 1.94.1 or newer, and a C compiler. Once both are present, the project needs the SDK and an async runtime, since Anthropic's Rust SDK (currently in beta) offers no synchronous interface. Run `cargo add anthropic` for the SDK, then `cargo add tokio --features macros,rt-multi-thread` for the Tokio runtime.